**Three steps from script to working status bar in Claude Code**

Getting a script's output to appear at the bottom of Claude Code takes three steps: save the script to a file, give the file execute permission, and point your settings at it. Permission comes from `chmod +x` followed by the file's path. The path goes in the `command` value of the `statusLine` field, with `type` set to `"command"`, in user settings (`~/.claude/settings.json`) or project settings. For a Bash script, the file can be `~/.claude/statusline.sh`, so the second step is `chmod +x ~/.claude/statusline.sh`. Scripts ending in `.py` or `.js` follow the same steps.